**Q: If I want a plugin I can install, I should be looking at anthropics/claude-plugins-official rather than claude-code-playground. Have I got that right?**

That's correct. According to the skills README of anthropics/claude-code-playground, installable plugins live in the GitHub repository anthropics/claude-plugins-official, at https://github.com/anthropics/claude-plugins-official. The playground's `skills/` directory holds something else: reusable skills that the Anthropic DevRel team uses itself and that are not part of the official plugin marketplace. The same README names one more repository, anthropics/skills, as the home of the official example skills and the Agent Skills spec.